**Prompting for a tough opponent in a debate practice artifact**

A debate practice artifact is an interactive tool Claude builds for rehearsing arguments, and the prompt that requests it can set how strong the opposition should be. One example reads: "Can you create an artifact where I can practice debating any topic against the strongest possible opponent? Make it genuinely tough - I need practice against the best case for the other side, not weak strawman arguments."